**An `auth.issuers` entry in self-hosted Claude Managed Agents**

`auth.issuers` is the list in the YAML settings file where a self-hosted Claude Managed Agents server's identity providers go. An entry looks like this:

```yaml
auth:
  issuers:
    - name: okta
      issuer_url: https://login.example.com/oauth2/default
      audiences: [api://cma-server]
      roles:
        - group: cma-admins
          role: admin
        - group: "eng-*"
          role: developer
```

Here the group `cma-admins` maps to `admin`, and groups matching `eng-*` map to `developer`. These `roles` entries aren't safe with providers that use one issuer URL for all customers, such as Google or GitHub Actions.